**Reporting back on work you earlier marked as running**

Several minutes ago you told Claude that a build had started, by answering call `toolu_01` on the Claude Messages API with `status: "running"`. The build is now done. To hand over its outcome, write a second `tool_result` for that same call ID and include it in the next `user` message, alongside the answer to a `wait` call if one is pending. Since this output ends the call, no `status` field is needed. Async tools call this block a late result.

```json
{ "type": "tool_result", "tool_use_id": "toolu_01", "content": "Job 12: build succeeded." }
```